**How do I undo an org-wide plugin override without losing group rules?**

*I overrode a plugin's organization-wide preference for a pilot. My plan is to write the marketplace's default value back. Does that restore things?*

It doesn't. In the Claude Enterprise Plugins API, any write to the `organization` target detaches an organization-owned plugin from its marketplace's default installation setting, even when the value you write equals that default. `organization_installation_preference_inherited` becomes `false`, and later changes to the marketplace default pass the plugin by.

To inherit again, remove the organization-wide setting, using a key with `write:plugins`:

```
DELETE /v1/organizations/plugins/{plugin_id}/installation_settings/organization
```

The inherited flag returns to `true` and the plugin follows the default again. Settings for individual groups stay as they were.